**Tightest workspace scoping available for a CMEK key on Claude Platform on AWS, covering `kms:DescribeKey` too?**

Name the workspaces by ARN. In the AWS KMS key policy for customer-managed encryption keys (CMEK), replace the wildcard `aws:SourceArn` value with a JSON array of full workspace ARNs:

```json
"ArnLike": {
  "aws:SourceArn": [
    "arn:aws:aws-external-anthropic:<REGION>:<AWS_ACCOUNT_ID>:workspace/<WORKSPACE_ID>"
  ]
}
```

Make the change in both statements for the service principal `aws-external-anthropic.amazonaws.com`: the one allowing `kms:Encrypt`, `kms:Decrypt` and `kms:GenerateDataKey`, and the one allowing `kms:DescribeKey`. Every call is then limited to the listed workspaces. The array must include each workspace the key is already attached to, and `<WORKSPACE_ID>` is the ID starting with `wrkspc_`. With the arrays in place, the `StringEquals` entry that lists compartment IDs becomes optional.